256 is the number of requests that one replica can have in flight upstream at the same moment. Since Claude Code version 2.1.274, a replica holding more open requests than that figure triggers a warning, and the figure itself appears in a startup log line. The component this limit and these messages belong to is the Claude apps gateway.